**I called `GET /v1/compliance/apps/chats/generated-files/{claude_gen_file_id}` expecting to get the spreadsheet Claude built, but all I got was a small JSON object. Did something go wrong?**

Nothing went wrong. That Claude Compliance API endpoint only describes a Claude-generated file, meaning a file the assistant created via tool use. It hands back fields like `filename`, `mime_type`, `size_bytes` and `md5`, and it never carries the file's contents. The actual bytes come from its sibling, the `/content` endpoint, so call that one when you want to download the spreadsheet. The metadata endpoint tells you what the file is, and `/content` delivers it.